A `"version": 1` can appear in a deployment response even though the request never named a version. This happens in the reference example for the Claude API's Create Deployment endpoint (`POST /v1/deployments`, Managed Agents beta): the caller sends `{"id": "agent_...", "type": "agent"}`, and the successful reply shows `{"id": "agent_...", "type": "agent", "version": 1}`. The resolved version is read from the response's `agent` object.